A first-year graduate student worries that an assistant helping with her sequencing analysis will quietly make scientific choices for her and start a long run on the wrong settings. The nextflow-development skill, from the bio-research plugin in Anthropic's knowledge-work-plugins repository, places a decision point in Step 5, before an nf-core pipeline runs on real data. There the skill tells Claude to confirm two things with the user.

The first is the genome, meaning which reference to use. The second is the set of pipeline-specific options, which depends on the pipeline. For rnaseq, which measures gene expression, the option is the aligner. For sarek, which does variant calling, it is the tools. For atacseq, which analyzes chromatin accessibility, it is `read_length`. If her data is RNA-seq, she should expect questions about her reference genome and her aligner.